**Q: I just moved to the Claude Code chat panel in VS Code. Where do I run things like `/usage`?**

Type `/` in the prompt box of the Claude Code VS Code extension. That opens the command menu, where you select an entry to run a command or to change how Claude Code is set up.

The **Slash commands** entry lets you browse, filter and run commands such as `/usage` or `/remote-control`. It requires version 2.1.257 or later of the extension. Some menu entries carry a terminal icon, and those open in VS Code's integrated terminal.